**Is there a way to script moving our Slack workspace onto a restricted runner pool with the Claude Tag API?**

No, an organization owner has to make that change in claude.ai. A request whose `settings.environment_id` would put a channel or workspace on a restricted runner pool fails with status `400` and the code `runner_pool_restricted`:

```text
settings.environment_id: names a restricted runner pool, which an organization owner chooses in claude.ai
```

The rule works in both directions. Taking a channel or workspace off a restricted runner pool returns the same code with a different message, and it also needs an owner. The Claude Tag API is in beta and offered to Claude Enterprise organizations only.